`nullable` is one of the schema keywords outside the JSON Schema standard that Claude Sonnet 5.6 doesn't take. In a Messages API request that uses structured outputs or strict tools, most such nonstandard keywords return a 400 error, so remove them from the schema. For `nullable`, put an `anyOf` in its place that lists the original schema alongside `{"type": "null"}`. A string value that may be null looks like this:

```json
{ "anyOf": [{ "type": "string" }, { "type": "null" }] }
```